Header-based beta opt-in, which works on the Claude API, does not carry over to Amazon Bedrock's InvokeModel API: a name placed in the `anthropic-beta` header is not where that API looks. Provided the platform accepts the beta, its name goes into the request body instead, with each name as its own array element rather than a comma-joined string. The array is called `anthropic_beta`, spelled with an underscore.

```json
{
  "anthropic_beta": ["thinking-binding-controls-2026-08-01"]
}
```